Two jobs sit on an operations manager's desk. One is to rewrite a three-line shift announcement. The other is to plan a warehouse move from a vague brief, where a wrong assumption about floor space in step one would spoil every later step.

These jobs suit different Claude models. A more capable model, such as Opus or Fable, handles ambiguity better and suits long tasks where one wrong step affects everything after it. On that kind of work it is more likely to reach the right answer, often in fewer turns, so the warehouse plan belongs there. A less capable Claude model, such as Sonnet, answers faster and does its best work on specific, more bounded tasks, which describes the announcement. The manager switches between them in the model menu next to the send button, among the models that the plan and any workplace admin make available.